Before writing a how-to about webhook notifications, a technical writer on a support team wants to know two things: what help articles already exist, and which bugs or requests have been filed. He uses Anthropic's Customer Support plugin, whose `/kb-article` command drafts a knowledge base (KB) article from a resolved issue.

Two data sources, each added through Claude settings, supply that material. A knowledge base, meaning the team's wiki, gives the plugin internal documentation and existing KB articles. A project tracker, meaning the team's issue tracker, gives it bug reports and feature requests. The plugin's included MCP connections cover both categories: Guru and Notion for the knowledge base, and Atlassian for the project tracker. The plugin's CONNECTORS.md file lists alternative tools in each category.